The IT manager of a regional grocery chain, Henrik, is asked to approve an AI assistant and wants a plain answer: through how many doors can this thing touch the company's systems?

For an agent built on the GitHub repository anthropics/commerce-agents, the answer is one per role. A deployment implements a single abstract backend class for each role it runs: `StorefrontBackend` in `shopping_agent/backend.py` for a shopping agent, and `MerchantBackend` in `merchant_agent/backend.py` for a merchant agent. Nothing else reaches the deployment's systems. Data flowing back is also handled at that boundary, since everything a backend returns is fenced before the model reads it. Henrik's review can concentrate on the team's implementation of those classes, because that implementation is the only connection between the agent and the chain's catalog, orders and pricing.